**Two cost-only dimensions: `cost_type` and `token_type`**

`group_by[]=cost_type` splits each row into one row for every cost type, and `group_by[]=token_type` splits token cost into one row for every token type. Both work only on the cost endpoint of Claude Platform's Usage and Cost Analytics API (beta), `GET /v1/organizations/analytics/cost`. Two ordinary limits skip them. They aren't counted among the five dimensions that `group_by[]` allows, and `limit` doesn't apply to them, which means a page may contain more than `limit` rows.